**Connector requirements for global entry points**

A global entry point is a mark on a connector tool that lets Claude list the tool's MCP App on the Artifacts page. The connector behind that tool has to satisfy two requirements. First, it must be remote, since a local server doesn't qualify. Second, it must either carry the Verified label in the directory or be a custom connector. A connector installed from a Community listing falls outside these requirements, and people open its app by asking Claude in a conversation.